**claude-tag-oncall with and without connected tools: a comparison**

The claude-tag-oncall plugin for @Claude in Slack runs whether or not any tool is connected. The difference lies in where its information comes from.

**With nothing connected.** No connection is required to begin. The plugin's skills ask people for pastes and links, and alerts that already post into Slack are used directly as posted. The main limit is that there is no live metric access, so an investigation cannot establish onset, magnitude or scope.

**With agent connectors.** An agent connector is an admin-configured credential that Claude holds. The table sets out what several connections change.

| Area | The limit it addresses | What the connection provides |
|---|---|---|
| Metrics / monitoring (Datadog, Grafana, CloudWatch, New Relic) | Alert text goes stale. | Monitor state and thresholds are live, and signals can be split by service, region or version. |
| Runbooks / docs (Notion, Confluence, Google Drive) | Checks and mitigation steps are generic. | The team's own first checks and mitigation steps are used. |
| Tickets (Jira, Linear) | "Open items" need something that tracks them. | They link to tickets opened from incident threads, with status. |
| Status page | The "is it us or them" question is open. | Upstream vendor status is visible, as is what customers have already been told. |

A monitoring connection also exposes the series behind every chart and adds deploy and event overlays. Feature flag tools (LaunchDarkly or similar) add flag flips near onset, plus the fastest-to-undo mitigation when a flip lines up.